Where does the refresh token go when rotating a stored OAuth credential for an MCP server in Claude Managed Agents (beta)? It sits one level down, under `refresh`, and not beside the access token. The credential type, access token and expiry timestamp stay at the top of the dictionary:

```python
auth = {
    "type": "mcp_oauth",
    "access_token": "xoxp-new-...",
    "expires_at": "2099-12-31T23:59:59Z",
    "refresh": {"refresh_token": "xoxe-1-new-..."},
}
client.beta.vaults.credentials.update(credential.id, vault_id=vault.id, auth=auth)
```

The Python method that writes these values is `client.beta.vaults.credentials.update`, which takes the credential ID first and then `vault_id` and `auth` by keyword.